**Hook types on the `PermissionRequest` event**

`PermissionRequest` is a Claude Code hook event in the permission flow that supports four of the five hook types: `command`, `http`, `mcp_tool` and `prompt`. Agent hooks (`type: "agent"`, an agentic verifier with tool access) are not supported. If one is configured on this event, Claude Code skips it and the permission flow continues as it would have. Allowing or denying from a hook requires returning the event's decision object from a command, HTTP or MCP tool hook.